**Is a deployment's Markdown body a system prompt?**

*In `ant apply`, the body of an agent's Markdown file is its system prompt. Does `deployments/nightly.md` work the same way?*

The layout matches, but the body means something else. For a Managed Agents deployment, the frontmatter (the YAML block between the `---` lines) is the deployment create body, and the Markdown body is the message that starts each run.

So the system prompt stays in the agent file, and the deployment file says what each run is asked to do. In the frontmatter, refer to other resources by path relative to the file:

```yaml
agent: ../agents/summarizer.md
environment_id: ../environments/cloud.yaml
```

`ant apply` fills in the IDs. It needs Anthropic's `ant` CLI 2.18.0 or later.